Wanting to see everything Claude considered, the developer of a plant-disease identifier types `"full"` as the visibility setting for its reasoning. The Claude API rejects the call with a 400 `invalid_request_error` of this form:

```text
thinking.{type}.display: Input should be 'summarized', 'omitted'
```

The `display` field in `thinking` controls how much of Claude's reasoning a response shows, and `"full"` is an unknown value. Sending a listed value clears the error. `"summarized"` returns a summary of the thinking, while `"omitted"` returns thinking blocks that have a signature and no text.

A second cause produces the identical message. The value `"updates"`, which asks for progress updates, fails this way when the request lacks the `thinking-display-updates-2026-08-18` beta. In that case the developer keeps `"updates"` and adds the beta.